**The 5,000-token guideline for custom skills**

Under 5,000 tokens is the size that the Claude Cookbook marks in its recommended folder layout for a custom skill's main document. The number goes with a design principle called Clear Documentation, which says the document should cover the skill comprehensively while staying concise. For anyone writing a custom skill to teach Claude a team's workflow, the file that both guidelines apply to is SKILL.md.